**From a status number to its Managed Agents error name**

Given only the status code of a failed call to the beta Claude Managed Agents API, the error category can be worked out. A 400 is `invalid_request_error`, a 401 is `authentication_error`, a 403 is `permission_error` and a 404 is `not_found_error`. Status 409 means `conflict_error`, 413 means `request_too_large` and 429 means `rate_limit_error`. In the 500 range, 500 is `api_error` and 529 is `overloaded_error`. The JSON body reports that name in the `type` field of its `error` object.